**I've done plenty of profile migrations. While restoring a user's old Claude for M365 store on Windows, why not copy the old Local Storage folder over as well and get their settings back?**

Don't do it. Leave the current Local Storage folder where it is, with nothing copied over it. Local storage is a single database for the whole browser profile, not something separate for the Claude add-in. The earlier folder therefore also holds the earlier sign-in, if there was one, and the data of every other address that uses that profile.

The restore swaps only the add-in's IndexedDB databases, such as chat history and uploaded skills. For settings like Instructions and Outlook's Writing style, have the user enter them again, from a copy if they kept one.